**The API key's organization in a replay test**

The organization behind the API key determines whether replaying a captured Claude API conversation is informative. When the key belongs to a different organization from the one that produced the capture, the preserved `thinking` blocks still get dropped, but the drop is not diagnosed and reveals nothing about the harness under test. Use a key from the organization that generated the conversation.